`enabled` and `previous_enabled` are optional, nullable booleans on the Compliance API's `claude_github_integration_created` activity, which records a GitHub integration being enabled for the organization. `enabled` gives the integration's state after the change. `previous_enabled` gives its state before the change and is null when the integration had never been configured. This activity can also include an `attestations` array of objects. The `claude_github_integration_deleted` activity, also listed by `GET /v1/compliance/activities`, has optional `enabled` and `previous_enabled` fields too.